**Questions and answers: PagerDuty endpoints that come with conditions**

Several PagerDuty REST API calls work only under certain conditions. These answers draw on the endpoint reference of the `pagerduty-api` skill in Anthropic's claude-tag-plugins repository.

*Can any account call the analytics endpoints?*
No. Analytics is available on some plan tiers only. Where it is available, `POST /analytics/metrics/incidents/all` returns aggregate incident metrics (MTTA, MTTR and counts) for a body like this one, in which `aggregate_unit` may be `day`, `week` or `month`:

```json
{"filters":{"created_at_start":"<start>","created_at_end":"<end>","service_ids":["<service id>"]},
 "aggregate_unit":"week","time_zone":"<zone>"}
```

Breakdowns by service and by escalation policy are at `/analytics/metrics/incidents/services` and `/analytics/metrics/incidents/escalation_policies`, and `POST /analytics/metrics/responders/all` covers responder workload.

*How does paging through raw incident data work?*
`POST /analytics/raw/incidents` returns per-incident rows with derived metrics, under the same plan-tier limit. It is cursor-paginated, so each response's `last` value is sent back as `starting_after` in the body of the following request.

*Does `GET /users/me` work with every token?*
It returns the current user and supports user-token auth only. To find other people, `GET /users` searches by name or email with `query`, filters by `team_ids[]`, and can include `contact_methods`, `notification_rules`, `teams` and `subdomains`.

*Who handles a user's sessions?*
`GET/DELETE /users/{id}/sessions`, which covers active browser and app sessions, is an admin operation.

*What does listing schedule overrides require?*
An override puts a named user on a schedule between a `start` and an `end`. `GET /schedules/{id}/overrides` requires both `since` and `until`, while `editable` and `overflow` are further options. Overrides are created by a `POST` to the same path with an `overrides` array whose `user` is a `user_reference`, and removed with `DELETE /schedules/{id}/overrides/{oid}`.